**Q: Do my Enterprise Frontier Safeguards customers receive Access Transparency records themselves? If not, how do I tell whose record is whose?**

They aren't delivered straight to customers. The records land in your platform's Compliance API Activity Feed, and that is where you check them.

To tie a record to a customer, work in this order:

1. Read `user_profile_id` on the record. If it's there, it identifies the customer.
2. If it's missing, take `resource_details.id`, which is the message ID, and find it in your own log of message IDs.
3. If the record carries neither field, it doesn't name any customer.

The second step depends on your platform logging message IDs for its Enterprise Frontier Safeguards (EFS) customers.